# Briefing: When the Tres Finance Commit Skill Applies and What It Needs

**Subject.** `tres-data-collection-commit` is a skill in the TRES Finance plugin for Claude Code, found in the GitHub repository anthropics/claude-plugins-community. Its job is to trigger a "Commit", meaning on-chain data collection in Tres Finance, for wallets that have already been onboarded.

**Triggers.** The skill is meant to activate on any request mentioning "commit", "collect", "data collection", "pull data", "fetch on-chain data", "sync wallets" or "refresh balances". It also applies when a user has just finished uploading wallets and is ready to bring in their on-chain data. Its listed example phrases include "Run the commit", "Pull balances for everything" and "Sync my wallets".

**Prerequisites.** Three conditions must hold:

1. The TRES Finance MCP (https://ai.tres.finance/mcp) is connected, so that its tools `get_viewer`, `execute`, `build_query` and `introspect` are available.
2. The org is authenticated, which means `get_viewer` succeeds and returns an `orgName`.
3. At least one wallet has been onboarded. Without wallets a Commit has nothing to collect, and the skill sends the user to `tres-wallets-upload` first.

**First check.** Authentication is tested in Step 1, where the skill has Claude call `get_viewer` and keep the `orgName`. The name is repeated in the later confirmation summary, which tells the user which org the run targets. A failed `get_viewer` call halts progress: Claude is instructed to say that the TRES MCP is not connected and to ask the user to connect it before continuing.